**Q: We have a case with a lot of flagged messages. I was told I need to rule on every single one before the API lets me close it. True?**

That isn't required. The `verdicts` body parameter of the Claude API's beta Respond to Review Case endpoint (`POST /v1/compliance/review/cases/{case_id}/respond`) is an optional array of your conclusions on individual messages of the compliance review case. You can leave it out, or include verdicts for only some messages, because they need not cover every one. Each `item_id`, the identifier of a message in the case, can appear only once in the array. Your conclusion on the whole case goes in the separate top-level `determination` parameter.